The troubleshooting table in the Web SDK Embedding guide of the Zoom plugin for Claude pairs three issues with solutions. If the camera or microphone is blocked, check the iframe's `allow` attribute. If a SharedArrayBuffer error appears, add the COOP/COEP headers (Cross-Origin-Opener-Policy and Cross-Origin-Embedder-Policy). If cross-origin errors occur, configure CORS (cross-origin resource sharing) properly.